What does Anthropic send when the agent in a marathon-coaching app stops and waits for the runner? The developer has sketched a screen that shows the agent's latest plan straight from the notification and needs to know which fields arrive.

A Claude Managed Agents webhook for an idled session has this shape:

```json
{
  "type": "event",
  "id": "whe_9d5c1f7e...",
  "created_at": "2026-03-18T14:05:22Z",
  "data": {
    "type": "session.status_idled",
    "id": "session_01XYZ...",
    "session_id": "session_01XYZ...",
    "organization_id": "8a3d2f1e-...",
    "workspace_id": "c7b0e4d9-..."
  }
}
```

The payload is thin, carrying an event type and resource IDs with no agent output, so the training plan is not in it. The handler switches on `data.type` and fetches current state, for example with `client.beta.sessions.retrieve(data.session_id)` in the Python SDK. Although `data.id` appears in the body, it is deprecated, and `data.session_id` is the field to read. The outer `id` identifies the event itself.